Every night, an automation drives a desktop network-analysis program by looking at the screen and operating its menus. It ran well on Claude Mythos 5.1. After the model ID became `claude-mythos-5-2`, the Claude API deployment failed with a 400 error, while a copy running on Amazon Bedrock kept working.

The cause is the computer use tool declaration. Claude Mythos 5.2 rejects a `tools` entry of type `computer_20251124` with a 400 error on every platform except Amazon Bedrock, where that earlier tool still works. On the other platforms, declare the `computer_toolset_20260801` toolset in its place. Swapping the type is only part of the job: the agent loop, the code that carries out the model's computer actions, has to be updated for the toolset too. Claude Mythos 5.2 is available only to organizations verified through Anthropic's verification programs.